**The date-formatting cases in our Claude app's eval fail no matter how many examples we add to the prompt. Is Claude simply bad at this?**

Check the grader before blaming the model. In eval hill-climbing (running a fixed eval, changing the app, re-running, and repeating), a feature that won't move whatever content you add is how mid-run grader drift shows itself. Two causes are worth looking for: a rubric that is subtly wrong for that one feature, and a canonical answer (the reference response the grader compares against) that has gone stale. Neither produces an implausible jump in the score, so watching for suspicious spikes won't catch it. Open the rubric and reference answers for the date-formatting cases and compare them with what Claude actually wrote.